**Why changed settings can take effect hours late in Claude Desktop**

New settings in a third-party (3P) deployment of Claude Desktop may land later than an administrator planned, because the restart holds off. Uploads, imports, and Terminal commands can postpone it by as much as 6 hours, and a locked keychain on a Mac by a further 6, with sleep time excluded. A value of `0` removes these waits. The delay was introduced on 2026-12-31 in v20.12914.0 and follows the period, 24 when left unset, given by `relaunchEnforcementHours`.